On-demand compaction and inline tool definitions are newer Claude betas, `compact-2026-09-04` and `inline-tools-2026-09-15` respectively. Each supplies an append-only form, which is a way to make a change without the history edit that would invalidate replayed `thinking` blocks under preserved thinking. They cover history shapes that have no such form without them. Availability is limited by platform and, for compaction, by model. Where a beta is missing, the older handling applies: measure the effect and decide, or freeze the history and replay it.